Setting `dangerouslyAllowBrowser` to `true` on the client enables browser support in the Anthropic TypeScript SDK, which is off by default so that API credentials are not exposed.

```typescript
const client = new Anthropic({
  dangerouslyAllowBrowser: true
});
```

The option does not override account configuration. Certain organization and workspace settings, zero data retention (ZDR) among them, continue to reject browser requests with a 401 error. Since page visitors can copy credentials from browser code, Claude API calls should still come from your back end.